**Decision guide: Always allow, Needs approval, or Blocked for Microsoft 365 write tools in Claude**

Admins on Team and Enterprise plans assign one of three settings to each write tool (a tool that sends, creates, or updates content) under Organization settings > Connectors > "Microsoft 365." Saving makes a change effective at once. If only some people should have write tools, Enterprise plans can grant them through custom roles.

**Choose Always allow when unattended use is acceptable.** Claude may then run the tool without asking anyone, including in "Automatically approve" mode and in some scheduled tasks, such as a Claude Code routine or a cloud scheduled task set to "Automatically approve." Eleven tools that send email or Teams messages, handle calendar events, or set automatic replies carry an approval limit in organizations that added the connector before November 9, 2026. Once the limit ends for a tool you set to Always allow, a member's earlier Always allow choice can take effect right away, and Claude can stop asking that person. Outside "Automatically approve" mode, everyone else is asked by default until they make that choice.

**Choose Needs approval when a person should confirm.** The cost is that scheduled tasks can lose access to the tool.

**Choose Blocked when the tool must stay off.** A saved Blocked setting is kept when the limit is removed.

**Leaving a tool unset also has a result.** For connectors added before November 9, 2026, on or after December 9, 2026:

- Any of the 11 tools not set individually becomes Needs approval, even under a default restriction of No restriction.
- Tools still blocked by default and unchanged are turned on as Needs approval.

Tools stay blocked if the whole connector is Blocked, and organizations that have enabled HIPAA aren't part of these changes.